A theater ticketing startup keeps a troubleshooting wiki full of pasted error sentences, and a new hire proposes reusing those sentences as `if` conditions in the service that calls Claude Platform's Compliance API. The wiki is a good home for them; the code is not.

Compliance API messages are stable enough to copy into runbooks, so a colleague can search for the text seen in a log. They might still be reworded over time, and a string comparison would then stop matching. The HTTP status code and `error.type` are part of the API contract, so handlers should test those:

```python
if status == 403 and body["error"]["type"] == "permission_error":
    flag_key_problem()
```

Here `flag_key_problem` is the team's own function. The message becomes the tiebreaker only for the few responses that share a status and type and carry no `error.details.error_code`.